A hobbyist running a home media server has a stuck transcoding job and tells Claude Code to shut it down. Claude tries a `pkill` command, and the reply contains:

```
is systemd --user
```

The message refers to `systemd --user`, which is not the job she wanted to end. Claude Code can return this message from either `kill` or `pkill`, and the fix is the same for both: ask Claude to use the process ID of the process that you want to stop. A process ID is the number that identifies one running process. She writes, "Find the process ID of the transcoding job and stop it using that ID."